Whenever the company's login service has a hiccup, users of Omar's MCP server are told their perfectly good tokens are invalid. His verifier treats every failure alike.

In the MCP TypeScript SDK, `requireBearerAuth` answers 401 when the verifier throws an `OAuthError` with the `InvalidToken` code, and 500 for any other exception. The example for protocol version 2026-07-28 uses this split. Three `jose` error codes mean the signing keys could not be fetched, not that the token is bad, so it rethrows them:

```typescript
const JWKS_OUTAGE = [
  "ERR_JWKS_TIMEOUT",
  "ERR_JWKS_INVALID",
  "ERR_JOSE_GENERIC",
];

// in the verifier's catch block
if (
  error instanceof errors.JOSEError &&
  !JWKS_OUTAGE.includes(error.code)
) {
  throw new OAuthError(OAuthErrorCode.InvalidToken, "Invalid access token");
}
throw error;
```

With this in place, Omar's key outages surface as 500 responses, and only bad tokens get 401.